To save space, a text-adventure game shortens old scene descriptions before each turn. The developer tests whether Claude objects: one run passes, a colleague reports a 400, and they argue over which result is the rule.

Possibly neither is. Claude's preserved thinking includes a prefix check, which tests whether the conversation before a replayed `thinking` block is unchanged, and `prefix_mismatch_behavior` selects the response to a mismatch. The game leaves that field unset. Except on Claude Opus 5.6, Claude Sonnet 5.6, Claude Fable 5.2, Claude Mythos 5.2 and Claude Mythos 5.1, an edited request with the field unset might or might not get the 400. Bedrock and Vertex add a rule based on when the account or project first used Claude there.

On a model outside those five, a single test settles nothing. The developer should stop editing sent scenes, or set the field explicitly.